Two tickets are open on a subtitle-translation service that calls Claude through Amazon Bedrock's `bedrock-runtime` endpoint. One asks for an accurate measure of how large a subtitle file is before it is sent. The other asks that requests carry an ID for the customer they are made for.

The first ticket is token counting. On `bedrock-runtime` it is available on select models, and it goes through Amazon Bedrock's `CountTokens` API, called with an AWS SDK.

The second is user profiles. This feature works on models that accept a user profile ID, and on this endpoint the ID is sent in the request body, not in a header.

Both features depend on the model, so the developer should confirm that the service's Claude model is covered for each one before closing either ticket.